A product manager sees two optional Model Context Protocol (MCP) add-ons on his team's roadmap, one broadly useful and one built for a single industry, and asks whether both will end up as built-in protocol features. SEP-2133, the Final MCP extensions proposal created 2025-01-21, treats that promotion as optional. An extension MAY eventually become a core protocol feature, and the move SHOULD be handled as a Standards Track SEP, a formal proposal for the core, with its own separate review by the core maintainers. Not every extension suits the core, and industry-specific ones are the stated example, so some may stay extensions indefinitely. He should plan without assuming promotion for either, and especially not for the industry one. SEP-2133 documents the design as accepted, and the current specification is authoritative.